**Reading the Spend Limits API through one Python listing**

A few lines of Python show how the Spend Limits API, which serves Claude Enterprise organizations only, maps onto an SDK.

```python
client = anthropic.Anthropic()

effective_limits = client.beta.organization.spend_limits.effective.list(limit=20)

for effective_limit in effective_limits:
    scope = effective_limit.scope
    if scope.type == "user":
        amount = effective_limit.amount or "unlimited"
        print(f"{scope.user_id}: {effective_limit.period_to_date_spend} of {amount}")
```

The client takes no key argument here because the Enterprise Admin API key sits in the `ANTHROPIC_API_KEY` environment variable. The loop visits each row, keeps those whose `scope.type` is `"user"`, and prints the user ID, the spend so far this month and the effective limit, which is the limit that applies to the member. Where `amount` is null, the word "unlimited" is printed.

The prefix `client.beta.organization.spend_limits` is Python's beta namespace for the API. TypeScript writes it `client.beta.organization.spendLimits`, and PHP writes `$client->beta->organization->spendLimits`. C# and Go capitalize each part as `client.Beta.Organization.SpendLimits`. Java and Rust chain method calls: `client.beta().organization().spendLimits()` in Java and `client.beta().organization().spend_limits()` in Rust. At a terminal, the `ant` CLI groups the commands under `ant beta:organization:spend-limits`.

At the HTTP level, effective limits come from `GET /v1/organizations/spend_limits/effective`. It is one of four endpoints in the spend limits resource. The others are `GET /v1/organizations/spend_limits/{spend_limit_id}`, which reads one spend limit by ID, `POST /v1/organizations/spend_limits`, which sets a per-user override, and `DELETE /v1/organizations/spend_limits/{spend_limit_id}`, which clears it. A second resource, spend limit increase requests, supplies the remaining four of the API's eight endpoints.